**Q: I maintain an MCP server with a tool that runs in the background and returns a lot of text. Why does Claude Code put the result in a file, and can my tool change that?**

Claude Code 2.1.346 (December 11, 2026) changed how large results from background MCP tools are handled: a result over 50,000 characters is saved to a file, so that it uses less context. Your tool's output has crossed that 50,000-character threshold. The limit isn't fixed, because a tool can raise it with `anthropic/maxResultSizeChars`. Keep the purpose of the change in mind when you decide: saving to a file was introduced to reduce context use, so a higher limit gives up some of that saving.